Due diligence, conveyancing and compliance are the three workflows that one Claude marketplace listing says its data powers, with the work taking place directly within Claude. In the listing's words, the data behind those workflows is "authoritative" and "source-of-truth". The listing that makes this claim belongs to InfoTrack, a plugin for legal, property and compliance searches in Australia.